Claude Sonnet 5.5 has a current cache-read price of $0.10 USD per million tokens on Claude Platform, half its launch price of $0.20 USD. A cache read is input served from the prompt cache, and its price differs by model. For the September 24, 2026, Claude Sonnet 5.5 benchmark runs in its cost and intelligence guide, Anthropic applied the current $0.10 rate to the token counts recorded for each run.